**A question in everyday words**

Tomás recently became office manager at a landscaping company with a dozen trucks. He has a question about the fleet and would rather type it as he would say it aloud and read a reply in sentences.

The Samsara MCP plugin for Claude includes an option for this. Its marketplace listing says users can ask the Samsara Assistant a question in plain language and get a written answer. Among the plugin's five listed tools is one named `samsara_assistant`.

Tomás would connect his Samsara account to Claude by signing in with OAuth, provided that an administrator in his organization has enabled MCP access. He then puts his question to the Samsara Assistant in ordinary wording and reads the written response. The listing notes that usage may count toward the organization's Samsara plan and AI credits.